**Where are the account-wide TSP settings in Zoom's API, and how do I set a TSP user's global dial-in URL?**

Account-level TSP information in the Zoom Meetings API lives at `/tsp`. GET on that path gets the account's TSP information (operation ID `tsp`), and PATCH updates it (`tspUpdate`). The global dial-in URL is set per TSP user on a different path, with operation ID `tspUrlUpdate`:

```
PATCH /users/{userId}/tsp/settings
```

These are three of the eight operations under the TSP tag in the Meetings reference of the Zoom plugin for Claude (anthropics/knowledge-work-plugins). The other five list, add, get, update and delete a user's TSP accounts.